**A working agent breaks after slow calls are made async**

An agent on the Claude Messages API ran without errors until its developer added the wait tool and began answering builds with `status: "running"`. Now requests return a 400 error, although the main model supports async tools. Another model in the request may not. The wait tool, a running result or a late result each extend the support requirement to it. The field to check is `model` in the advisor tool.